**The `ids[]` filter and `next_page` when listing files**

`ids[]` is a filter accepted when listing files through the Files API on the Claude API, and `page` and `next_page` are the names used for paginating that list. All three were part of the current response format as of August 19, 2026. That format was what requests received when they left out the `files-api-2025-04-14` beta header, whereas `/v1/files` requests that included it received the previous format.